**What to ask staff before writing a Claude policy**

*What goes on the staff survey? Nonprofit, Claude Team, no AI policy yet.*

Claude Academy's nonprofit tutorial uses three questions, sent as an anonymous form before the AI use policy is drafted:

1. What are you already using AI for at work, if anything?
2. What would you want to use it for if you knew it was OK?
3. What type of data do you want to use with AI?

Finish with an optional field: "Anything else you'd like to share?" Tell staff there are no wrong answers and that responses are anonymous. On Team the form goes to all staff, while on Enterprise it goes through team leads. Allow 3-4 days.